# Availability of the Admin API for project tags

The Admin API for project tags is a beta part of the Claude API, available to eligible Claude Enterprise organizations. It includes Get Project Tag Key (`GET /v1/organizations/apps/project_tag_keys/{project_tag_key_id}`), which retrieves a tag key that the organization defined in claude.ai. Get Project Tag Key requests must carry `anthropic-beta: ce-project-tags-2026-10-09`, and an organization that doesn't have access to project tags gets `404` from the endpoint.